Tomasz copies his identity provider's full discovery address, ending in `/.well-known/openid-configuration`, and is about to paste it into the Claude Desktop sign-in configuration for his game studio.

He should trim it first. In Claude Desktop on third-party (3P), the `issuer` attribute of the `inferenceIdpOidc` object (since version 2.7032.0) takes an HTTPS issuer with OIDC discovery, entered as the discovery URL without `/.well-known/openid-configuration`. The trailing slash matters: if the `issuer` value in the discovery document ends with a slash, the configured value ends with one too.

The alternative is to leave `issuer` out and set both HTTPS endpoints, which are used together when no issuer is set:

```json
{
  "inferenceIdpOidc": {
    "clientId": "<client-id>",
    "authorizationUrl": "https://<authorization-endpoint>",
    "tokenUrl": "https://<token-endpoint>"
  }
}
```